Section 6, titled "Support and Warranties", of the Individual Contributor License Agreement v2.2 for Anthropic's claude-code-playground GitHub repository places no expectation of support on contributors. A person who signs the agreement is not expected to support their Contributions, meaning original works of authorship intentionally submitted to Anthropic, PBC, except to the extent they desire to do so. The contributor may provide support "for free, for a fee, or not at all."